The safe harbor note is the seventh section of the quarterly estimated tax summary in tax-season-organizer, a skill in Anthropic's Small Business plugin. It is a reminder to the business owner to ensure that total payments meet 100% of prior-year tax. The figure rises to 110% if AGI (adjusted gross income) exceeded USD 150k. Like the rest of the summary, the note is for an accountant's review and is not tax advice.